**How a running workflow run gates outcome evaluation**

Evaluation against a defined outcome (clients define one with `user.define_outcome`) is blocked in a Claude Managed Agents (beta) session for as long as a dynamic workflow run is running. No evaluation starts in that period. After the run ends, the server sends the agent an ending notice, and the turn that the agent takes on it is able to start an evaluation.